An enterprise architect has to recommend how her company should connect AI to its applications, and her committee wants to know what technology leaders at other firms think before agreeing.

Two outside executives are quoted on MCP in Anthropic's Workato case study. Laurent Farci, Chief Information Officer at .monks, said "MCP is quickly becoming the standard for how AI works with corporate applications," and that with Workato Enterprise MCP, Workato's managed connections to business systems, organizations can connect AI to business capabilities securely from day one. Angela Stewart, Vice President of Enterprise Solutions at Nasdaq, called MCP "the universal bridge between AI and enterprise action," providing secure, governed and instant access to business capabilities. Both views are the executives' own, offered in the context of Workato's product.